# How to gather evidence after `policy_denied` in an OpenShell sandbox

These steps come from NVIDIA OpenShell's policy advisor guide, which applies when OpenShell blocks a network request and `policy_denied` shows up in the response or the logs. The `anthropics/claude-quickstarts` repository includes an unmodified copy from OpenShell v0.1.2 (Apache License 2.0), named `policy_advisor.md`, in `managed-agents/self-hosted-sandboxes/openshell-policy/sandbox/openshell-skills/`. Before drafting any proposal to change the policy, the agent collects facts in a fixed order.

1. **Start with the denial itself.** The response body is the first evidence. Eight of its fields matter: `layer`, `method`, `path`, `host`, `port`, `binary`, `rule_missing` and `detail`.

2. **Look at the policy in force.** The sandbox has a local policy API at `http://policy.local`, and one call returns the current effective policy as YAML:

   ```
   GET http://policy.local/v1/policy/current
   ```

3. **Consult the denial log if the body fell short.** The guide makes this step conditional on an incomplete response body:

   ```
   GET http://policy.local/v1/denials?last=10
   ```

The third call returns the most recent denials that this sandbox has seen at the network level or at L7, the application layer, ordered newest first. They arrive as raw shorthand log lines, not structured records. A line holds the timestamp, class, severity, action, host/port, binary and policy name, and for a denied event it also gives a short reason. Reading the lines as they are is enough, according to the guide, and parsing them into fields is unnecessary.